**Incident review: an attachment listing that stopped early**

*Background.* Projects in claude.ai bundle related chats with custom instructions, knowledge base content, and attached files or text documents. Our Claude Enterprise script reads them through the Compliance API, which offers List projects, Get project details, List project attachments, and Get project document content. Those endpoints also return projects in the new projects experience, where Claude runs the work in remote sessions.

*What happened.* The script reported fewer attachments than a project held. It ended its loop whenever a page contained fewer entries than `limit`.

*Cause.* A page of projects or attachments can be short, or even empty, while `has_more` is still `true`. Only `has_more` set to `false` marks the end. These two lists use an opaque `next_page` token that goes back in the `page` query parameter, unlike chats and the Activity Feed, which use `first_id`/`last_id` cursors.

*Fix.* The corrected Python loop uses a Compliance Access Key with `read:compliance_user_data`:

```python
import os
import requests

url = ("https://api.anthropic.com/v1/compliance/apps/projects/"
       "claude_proj_01KGp4eZNug9ri4kE35RSppq/attachments")
headers = {
    "x-api-key": os.environ["ANTHROPIC_COMPLIANCE_ACCESS_KEY"],
    "anthropic-version": "2026-10-21",
}
params, attachments = {}, []
while True:
    response = requests.get(url, headers=headers, params=params)
    response.raise_for_status()
    body = response.json()
    attachments.extend(body["data"])
    if not body["has_more"]:
        break
    params = {"page": body["next_page"]}
```

*Second finding.* A later step treated the last attachment as the newest one. That matches the usual order, which is `created_at` ascending with `id` breaking ties. It fails for projects in the new projects experience, whose attachments are ordered by file path. Project lists themselves come back by creation date, oldest first.